**"Chat + Claude Code" seat versus the "chat" capability in Claude Enterprise**

"Chat + Claude Code" is the name of a seat type on legacy dual-seat Claude Enterprise plans, which offer it alongside a Chat seat. It is separate from the "chat" capability found in custom roles. That capability governs chat access for any member whose role is set to "Custom", and it does so on any plan, not just the legacy dual-seat plans.